**Resumable Messages on Amazon Bedrock: the restrictions**

Resumable Messages is in beta on both Amazon Bedrock and Amazon Bedrock (bedrock-runtime), and neither offers it in AWS GovCloud. On bedrock-runtime there is one more restriction: it works through InvokeModel only, not through Converse. The feature, which lets a paused Claude turn be continued, also has beta status on the Claude API, Claude Platform on AWS, Claude Models on Google Cloud (both Anthropic managed and Google managed) and Microsoft Foundry.